**I turned off the mounted drive prompt in Claude Code and allowed `rm`, so nothing on my external drive should prompt anymore. Yet `rm -rf /Volumes/USB/other` still asked. Is this a bug?**

No, that is expected. `CLAUDE_CODE_DISABLE_MOUNTED_DRIVE_RM_PROMPT=1` removes only the prompt whose reason is `Dangerous rm operation on mounted drive path`. In Manual mode with an allow rule for `rm`, Claude Code still asks when the target sits outside your working directories. If you work in `/Volumes/USB/project`, the folder `/Volumes/USB/other` is outside, so its removal gets a prompt without the mounted drive reason.

The fix is to add a directory that contains the target to the Claude Code session. Once you do, this particular prompt stops.